Thesis-tracker, a skill in the equity-research plugin of Anthropic's anthropics/financial-services repository, sets a minimum schedule for revisiting investment theses. It advises reviewing them at least quarterly. The advice applies even when nothing dramatic has happened, so a quiet period for a company does not remove the need for the review under the skill's guidance.